**Troubleshooting: Claude can't use the web in Claude Cowork (Team and Enterprise)**

*Symptom:* A member reports that Claude won't browse during a Cowork session, or that the browser won't open.

*First, identify the browser.* Cowork has two routes to the web. One is a browser built into the Claude Desktop app. The other is the member's own Chrome browser, used through the Claude in Chrome extension. An organization can enable one, both, or neither, and each has its own settings page.

*If the member expects the built-in browser:*

- Confirm that Claude Desktop is open and online, because the built-in browser requires both.
- Look at Organization settings > Capabilities (claude.ai/admin-settings/capabilities). The built-in browser is normally on by default on Team and Enterprise plans, but an owner may have turned it off. While it is off, users can't open it and Claude can't use it.
- Check whether the organization has enabled HIPAA. In that case the built-in browser remains off until an Owner turns it on under Capabilities.
- Check whether the HIPAA configuration is applied to Claude Code (local mode) and Cowork (local mode). If so, the built-in browser isn't available, and there is no setting that enables it.

*If the member expects Claude in Chrome:*

- Review Organization settings > Claude in Chrome (claude.ai/admin-settings/browser-extension), which controls it for the organization.
- Inspect the member's browser. The organization setting doesn't replace the extension, which still has to be deployed or installed there.